At a company selling industrial equipment, the sales director is frustrated. His team's deals move through site visits and trial installations, but the off-the-shelf software offers fixed stages that match none of this. Reps keep side spreadsheets as a result.

CRM (customer relationship management) and pipeline management is one of the uses named in the Claude Marketplace listing for Base44, an app-building platform powered by Claude. According to the listing, a team can build a sales pipeline that maps to how it actually works. Reps then track deals, log activity and see forecasts in one place, without adapting to a generic template. For this director, that means shaping the pipeline around the way his reps already sell, with the team building the tool on its own and no developer required.